"The Founder's Playbook: Building an AI-Native Startup" is a guide from Anthropic, published on claude.com. It remaps the four core stages of the startup journey for 2026: Idea, MVP (minimum viable product), Launch and Scale. For each stage, the guide examines what the work looks like when AI is core to a company's technical and organizational development, what the right tools are for that phase, and how founders who use those tools are compressing timelines.